Checking whether the Claude API is getting OpenTelemetry spans to a destination takes one look at the Console's OpenTelemetry settings page. A successful last attempt reads **Healthy**, and a failed one reads **Failing**, with the error shown on hover. Before any attempt has been made, the label is **No data**. A destination that receives no spans is marked **Disabled**, and hovering reveals why. All four labels appear in the **Delivery** column, which can lag by up to a minute.